A fitness-coaching app on Claude Sonnet 5.5 drops old progress photos from the chat once a size cap is hit. No errors have appeared, and the developer wants evidence of whether this quietly harms Claude's earlier reasoning before he rewrites anything.

Dropping media from earlier turns is an edit under preserved thinking, where each replayed `thinking` block must match the conversation that produced it. On Claude Sonnet 5.5 with `prefix_mismatch_behavior` unset, a request can fail that check without getting an error.

To see those failures, he sends the `thinking-binding-controls-2026-08-01` beta header alone and leaves `prefix_mismatch_behavior` unset. A request that fails the check but gets no error then reports one `thinking_mismatch_allowed` entry for each thinking block that failed. Those entries show that the photo cap breaks the match even though the replies succeeded. Later requests with the same edit might still get a 400.